Your Anthropic account team supplies the tunnel check when a Claude Enterprise research preview MCP tunnel is on a release before 3.0.0. This applies during a leak response for a tunnel whose page in claude.ai says "Use connect tokens for this tunnel" or shows a **Beta token**. If the response requires checking such a tunnel, ask the account team for the check. Leave every certificate unrevoked until then.